**Q: Package is installed. What's the smallest Swift snippet that gets a reply from Claude via Apple's Foundation Models?**

Create a `ClaudeLanguageModel`, the entry point of the beta `ClaudeForFoundationModels` package, and pass it to `LanguageModelSession`:

```swift
import FoundationModels
import ClaudeForFoundationModels

let model = ClaudeLanguageModel(
  name: .sonnet5,
  auth: .apiKey(ProcessInfo.processInfo.environment["ANTHROPIC_API_KEY"] ?? "")
)

let session = LanguageModelSession(model: model)
let response = try await session.respond(to: "Plan a 4-day trip to Buenos Aires.")
print(response.content)
```

From there, use the session exactly as you would with any Foundation Models provider. The `.apiKey` credential is for simulator development. A key bundled in a shipping app can be extracted, so don't release with one. The package needs Xcode 27 (beta) and iOS, macOS, visionOS or watchOS 27 (beta).